When an agent loop's input grows past a size you pick, such as 100,000 tokens, you can have the history summarized. With the Anthropic Python SDK's `client.beta.messages.tool_runner()`, created with `betas=["compact-2026-09-04"]` (a beta you must pass yourself), check each yielded message's usage and schedule the compaction from the loop:

```py
for message in runner:
    if message.usage.input_tokens > 100_000:
        runner.compact_before_next_turn()
```

No extra guard against double compaction is needed. The compaction response also passes through this loop, but a call to `compact_before_next_turn()` made while handling that particular message has no effect.